**Finding what differs between a refusal and its retry**

The Claude API may reject a fallback credit token, the beta mechanism (`fallback-credit-2026-07-01`) that avoids a second caching charge on a retry to another model, with this 400 error:

```text
fallback_credit_token: request body (including render-shaping fields such as tool_choice/thinking) does not match the original refused request
```

Reordered keys or different spacing can be ignored, because neither affects matching. To locate the real difference, write both bodies to a log and set them side by side, and do the same for the two `anthropic-beta` headers.